A bug bounty hunter builds a booby-trapped repository, points a vulnerability scanner at it, and watches the repository's contents steer the scan. She drafts a report claiming the scanner can be manipulated.

If the scanner is the Claude Security plugin for Claude Code, its security policy already addresses this case. The policy's trust model, its statement of what the plugin assumes is safe, begins: "The code you scan is trusted." The plugin does not attempt to stop a hostile repository from influencing a scan, and anything downstream of a hostile repository is out of scope for security reports. A scan runs in the user's own session with no isolation layer of the plugin's own. For code that isn't fully trusted, the policy says to sandbox the whole session first.